"Get started with Claude Tag" is the opening part of the Claude Academy course "Introduction to Claude Tag". It contains five lessons. The first is "Tag Claude to see what you can do". Three lessons then take one location each: "Claude in a DM" (a direct message), "Claude in a public channel" and "Claude in a private channel". The part closes with "Pick the right place for the work".